**Letting an agent continue while its tools run**

By default, an agent in a session created from a Managed Agents deployment (beta, Claude API) pauses until its tool calls return results. To have it carry on working and answer messages in the meantime, set `async_tools` to `{"type": "enabled"}` in the Create Deployment request, `POST /v1/deployments`. Every model the agent can use has to support async tools, or the request fails with a 400. Leaving the parameter out gives the waiting behavior, the same as `{"type": "disabled"}`.